# Annotated listing: what each line of a regional Bedrock request to Claude does

The command below sends a prompt to Claude through a US regional endpoint (CRIS) on Amazon Bedrock's `bedrock-runtime`. A regional endpoint routes traffic through a specific geography, unlike the dynamically routed global endpoint.

```bash
curl https://bedrock-runtime.us-west-2.amazonaws.com/model/us.anthropic.claude-opus-5-6/invoke \
  --aws-sigv4 "aws:amz:us-west-2:bedrock" \
  -u "$AWS_ACCESS_KEY_ID:$AWS_SECRET_ACCESS_KEY" \
  -H "x-amz-security-token: $AWS_SESSION_TOKEN" \
  -H "content-type: application/json" \
  -d '{
    "anthropic_version": "bedrock-2023-05-31",
    "max_tokens": 1024,
    "messages": [{"role": "user", "content": "Hello, world"}]
  }'
```

- **The URL** names the AWS region in the host and carries the model ID, `us.anthropic.claude-opus-5-6`, in the path before `/invoke`.
- **The `us.` prefix** stands where `global.` would stand in a global request. Any substitute prefix must be one that the model takes.
- **`--aws-sigv4`** signs the request, and its value names `us-west-2` a second time.
- **`-u` and `x-amz-security-token`** supply the access key ID, the secret access key and the session token.
- **The JSON body** holds `anthropic_version` set to `bedrock-2023-05-31`, along with `max_tokens` and `messages`.

Region and prefix are tied together, because the request must reach an AWS region that the prefix covers. `us-west-2` is covered by `us.`. An `au.` model ID, for a model that takes that prefix, would be sent to a region such as `ap-southeast-2`.

With the `ant` CLI, the same call is shorter. The region moves into the `ANTHROPIC_BEDROCK_REGION` environment variable, and the model ID becomes a flag:

```bash
ANTHROPIC_BEDROCK_REGION=us-west-2 ant messages create \
  --model us.anthropic.claude-opus-5-6 \
  --max-tokens 1024 \
  --message '{role: user, content: "Hello, world"}'
```

Here `--max-tokens` corresponds to the body's `max_tokens`, and `--message` supplies the user turn.